Zero data retention, abbreviated ZDR, has an eligibility status per feature on Claude Platform. A developer checking whether Claude's file viewing and editing qualifies will find that it does, though Covered Models are subject to restrictions. The feature in question is the text editor tool, named `str_replace_based_edit_tool` in Messages API requests, which runs client-side in the developer's own environment.